**The test-request check** is how you confirm customer-owned storage under Enterprise Frontier Safeguards (EFS, in beta), the setting that keeps a workspace's Sealed Safety Data in an Amazon S3 bucket in your own cloud account. Run it before the workspace carries traffic that must be stored there. Send requests containing no sensitive data until new objects appear under `slab/` or `safeguards-data/slab/`, then stay on test requests for 10 more minutes. Anthropic's servers don't all pick up the change at once, so data sent sooner might go to Anthropic-managed storage. The check proves nothing if another workspace already writes to that bucket; ask your Anthropic account team instead.